`claude-fable-5-2` is the model ID that replaces `claude-opus-5-5` when migrating from Claude Opus 5.5 to Claude Fable 5.2. In Python:

```python
model = "claude-opus-5-5"  # Before
model = "claude-fable-5-2"  # After
```

The two models use the same Messages API and the same tool use patterns. Both always think adaptively, and both return a 400 error for forced tool choice, so those parts of existing requests carry over.